Priya runs a reading group at a machine learning lab, and every week she copies passages from research papers into a chat window by hand before asking her questions. She wants a program that finds the relevant passages itself and then answers from them.

That pattern is retrieval-augmented generation (RAG), and the Claude Cookbook has a Python tutorial for it: "Claude RAG agents with LangChain v1", written by James Briggs and published on March 14, 2024. It builds a RAG agent from four parts. LangChain v1 is the agent framework. Claude is the LLM, the language model behind the agent. Voyage AI produces the knowledge embeddings, which are vectors that represent the text. Pinecone, a vector database, powers the knowledge retrieval. To follow it, Priya needs API keys for Claude, Voyage AI and Pinecone.